**The Docker Compose box we set up first for our MCP tunnel is going away, but two hosts we added later are staying. They use its certificate. What now?**

Promote one of the added hosts to first host before you stop the old one. In a Claude Enterprise MCP tunnel, added hosts use the first host's server certificate and certificate authority (CA), so the CA has to move:

1. Copy everything in `data/` except `connect-token` from the first host to the chosen host, preserving owner and mode.
2. Delete any transfer copy, but keep your backup of `data/`.
3. Move the daily renewal to that host.
4. Create both containers again there.

This move is needed only when a first host leaves and added hosts using its certificate stay. Otherwise, skip it.